**Why raw vulnerability findings need a filter**

One root cause can be reached from two paths and show up twice in a bug list, and now and then a reported bug fails to hold up. Both are expected in the raw results of the Claude Cookbook vulnerability detection agent (Python Claude Agent SDK, model `claude-opus-4-7`), since its bug-finding step favors recall: duplicates are usual and unsound findings occasional. The pipeline filters these results in a distinct stage that comes right after the find step, and that stage is named triage.